**Q: My understanding is that the review crew's merge queue job never touches the PR's code or the API key. Is that right, and what about the GitHub App key if we use the hard gate?**

That's right. The queue job of the pull request review crew (`pr-review-crew` in anthropics/claude-quickstarts) checks out only the default branch, holds no model key and runs none of the pull request's code.

The hard gate is the option in which `gate.yml` moves the `review-crew / people` check to your own GitHub App. With it, the queue job in `gate.yml` does this work using your App. It runs after the regular queue job's run, and it runs from the default branch. Because of that, the App's key never reaches the queue's branch, which holds the pull request's code.